A third-year student named Hye-jin is tired of repeating her state, her exam and her worst subjects every time she sits down to practice. She wonders where a study tool would keep that information.

For the `bar-prep-questions` skill in the law-student plugin of Anthropic's claude-for-legal repository, the answer is two files in one folder:

```
~/.claude/plugins/config/claude-for-legal/law-student/CLAUDE.md
~/.claude/plugins/config/claude-for-legal/law-student/study-plan.yaml
```

The first is the practice profile. The skill tells Claude to load it for the bar jurisdiction, the exam format (NextGen, traditional UBE or state-specific), the weak subjects and the prep course. The second is loaded only if it exists. It shows which subject is scheduled for today and which subtopics are still weak, so a session can follow Hye-jin's plan when she has one.